**Spelling out what each moderation label means for Claude**

Suppose that an application already sends Claude a list of unsafe category names with every user comment, ordinary prompt engineering has been applied, and the scenario is complex enough that better performance is still wanted. One further step is to write down the meaning of every category and to supply phrases associated with it, in addition to the names. Anthropic calls this advanced content moderation strategy "Define topics and provide examples." It builds on the category list, which stays in the prompt sent through the Claude API.